**Q: I run my business solo and marketing jargon loses me. Is growth-pulse going to be full of it?**

It is written to avoid that. The growth-pulse skill in Anthropic's small-business plugin tells Claude not to use marketing vocabulary the owner doesn't use. Its audience is owner-operators, who are often the entire marketing department, and funnel-speak makes the report feel written for someone else.

The skill's gotchas file marks this wording as bad:

```
Top-of-funnel velocity improved while MQL-to-SQL conversion degraded.
```

It replaces that with:

```
More new leads came in than last month, but fewer of them turned into real
opportunities.
```

Both versions carry the same finding, and the file's point is that the plain one gets acted on.